Analysts at an asset manager already use a Cowork plugin to check new-client onboarding files. The head of the platform team wants the same checks triggered from the firm's own workflow engine and wonders whether he must rebuild the agent and keep two versions in step.

He does not need to. In Anthropic's `anthropics/financial-services` repository, the directory `managed-agent-cookbooks/kyc-screener` holds the KYC Screener (know-your-customer screening) managed-agent template, and it shares the same source as the `kyc-screener` Cowork plugin. That directory is the Managed Agent cookbook for `POST /v1/agents`.

The repository ships every agent in two ways: as a Cowork plugin that analysts install, and as a Claude Managed Agent template that a platform team deploys behind its workflow engine. Each template directory is a deploy manifest that references the canonical system prompt and skills from the matching plugin, so both surfaces run from one source of truth.